**Review comments on a wind-down checklist for a Claude project**

The draft below is for shelving a project in Projects (public beta on Pro, Max, Ultra, Team, and Enterprise plans), where Claude runs tasks as threads.

```text
1. In the last cloud thread, switch off the issue-tracker connector.
2. Archive the project; everything stops.
3. To return later, click Unarchive.
4. If we never return, Delete it (this also clears the GitHub branches).
```

**Line 1.** A connector is an MCP server on your claude.ai account. At claude.ai/code, a running cloud thread lists its connectors under **Connectors** in the **+** menu beside the message box. Turning one off there reaches beyond that thread: the choice is stored as your account default, so new threads and claude.ai chats start without the connector until you re-enable it. Drop this step unless that is intended.

**Line 2.** "Everything" overstates it. **Archive**, in the sidebar menu, hides the project, archives its cloud threads, stops those running or watching a pull request, and keeps scheduled tasks from running while archived. A thread on your computer continues. Add a step: click the laptop icon in that thread's header and select **Disconnect**.

**Line 3.** Say where the button is and what follows. Open the project from the Projects page, click **Unarchive**, then tell Claude in the project conversation which work to pick up.

**Line 4.** The parenthesis is wrong, because branches and pull requests that threads pushed to GitHub aren't affected. **Delete** does remove the project's threads, memory, and files, and it turns off scheduled tasks. Mark the step as irreversible.